**How to make failing thinking blocks drop instead of raising an error (Python SDK, beta)**

The Claude API checks that `system`, `tools`, and earlier messages are unchanged since a model with preserved thinking produced a thinking block. This is the prefix check. To decide what happens when a block fails it, send the beta header `thinking-binding-controls-2026-08-01`. The header adds two things: the request setting `thinking.block_binding.prefix_mismatch_behavior` and an `input_transformations` array in the response.

This request to Claude Opus 5.6 asks the API to drop invalid blocks:

```python
import anthropic

client = anthropic.Anthropic()

response = client.beta.messages.create(
    model="claude-opus-5-6",
    max_tokens=16000,
    thinking={
        "type": "adaptive",
        "block_binding": {"prefix_mismatch_behavior": "drop_block"},
    },
    messages=[
        {
            "role": "user",
            "content": "What is the greatest common divisor of 1071 and 462?",
        }
    ],
    betas=["thinking-binding-controls-2026-08-01"],
)

for block in response.content:
    if block.type == "text":
        print(block.text)

print(f"Input transformations: {len(response.input_transformations or [])}")
```

The last line prints a count of 0. This is a first turn, so no earlier thinking was sent back and the array is empty.

On a later turn whose thinking fails the check, `"drop_block"` makes the API remove the invalid blocks and complete the request. Those blocks aren't billed, although dropping them can cost more.

Keep thinking on when you send the setting. With thinking set to `"disabled"` or `"between_tools"`, including `prefix_mismatch_behavior` returns a 400 error on every model. The example uses `"type": "adaptive"`, which avoids that.